**When the model "calls a tool" through MCP, does it talk to the server directly?**

No. In the Model Context Protocol (MCP), the AI application sits between the language model and the server. When the model decides mid-conversation to use a tool, the application intercepts that tool call, works out which MCP server it belongs to, and routes it there. The call is executed, and the application hands the results back to the model as part of the conversation flow.

This relay is what gives the model reach beyond the chat. A weather question can be answered with real-time data from a server's tool, and the same path lets the model perform actions in the external world.